**`--base-dir` with several Claude Code self-hosted runners on one host**

`--base-dir` should name the same path on every Claude Code self-hosted runner that shares a host, but the storage behind that path must be separate. Put each runner in its own container, and back the path with storage that no other runner's container mounts. Each runner then has its own working directory. Runners are the processes that execute cloud sessions inside your network in a self-hosted environment, a feature in public beta on Team and Enterprise plans.